When Anthropic has verified the identity of a plugin's developer, the Claude marketplace shows that plugin with the developer tier Verified. One plugin holding this tier is Markifact's tool for working with Google Ads in Claude, which is listed under Marketing and APIs with the name Google Ads by Markifact.